Two founders want an agent to vet suppliers for restaurants. Neither has done the job, and their first design already includes a dozen components. They ask where to begin.

Two best practices from the Outtake team, which built the Recon Agent cyber investigator on Claude, apply here. Both appear in Anthropic's July 22, 2026 article. The first is "Be the agent first": run the real task yourself and pull domain expertise from customers and design partners. This yields a fixed standard of "good" to hold every later iteration against. Outtake's engineers ran real cyber investigations themselves before building any part of their agent.

The second asks whether each piece of complexity is earned. Find the simplest working version, automate piece by piece, and add complexity only when results justify it, the same discipline as in traditional software. The founders would vet several suppliers by hand, then automate one step.